A self-hosted Claude Managed Agents release that includes risk detection is a prerequisite for setting up email. Risk detection is the feature that emails you about new high-risk sessions found by a daily check and about agents that it pauses. Before you add SMTP settings, upgrade every server to such a release. The requirement covers all of your servers, not just one.